Sunil's Python agent handles a sprawling documentation repository, and his main prompt has grown a long paragraph explaining how to proofread. He would like a separate helper that does only proofreading, set up in code.

The Python Agent SDK offers `AgentDefinition`, a dataclass that configures a subagent programmatically. It has two required fields: `description`, a natural language description of when to use the agent, and `prompt`, the agent's system prompt. Every other field is optional and defaults to `None`. The definition goes into the `agents` dict of `ClaudeAgentOptions`, keyed by a name Sunil chooses:

```python
from claude_agent_sdk import AgentDefinition, ClaudeAgentOptions

options = ClaudeAgentOptions(
    agents={
        "proofreader": AgentDefinition(
            description="Proofreads documentation pages",
            prompt="You are a proofreader. Report typos and unclear sentences.",
        ),
    },
)
```

The proofreading paragraph moves out of his main prompt and into `prompt`.